Tomás administers Salesforce for a wholesale distributor. This week he has a few test entries to remove, a long list of accounts to correct, and several prospects who have agreed to buy and should move on from lead status. He wonders how much of it can be done from Claude.

All three jobs fall within what the Windsor.ai for CRM plugin in the Claude marketplace lists for Salesforce. Working through Windsor.ai, it can create, update and delete Salesforce records, which covers removing the test entries. It can also update or upsert records in bulk, where upsert means updating a record if it exists and creating it if it does not; that fits the long list of corrections. Finally, the plugin can convert leads, which handles the prospects who are ready to become customers.